**My MCP server is an in-cluster Service on managed Kubernetes, so its IP must be private. Why does the Claude Platform MCP tunnel proxy log `IP validation failed: <ip> is not a private address`?**

In-cluster doesn't guarantee RFC1918. Some managed Kubernetes distributions allocate the Service CIDR outside `10.0.0.0/8`, `172.16.0.0/12`, and `192.168.0.0/16`, which are the only ranges the proxy dials by default in MCP tunnels (research preview). Check your cluster:

```bash
kubectl get svc kubernetes -n default -o jsonpath='{.spec.clusterIP}'
```

Should the returned address fall outside those private ranges, look up your cluster's Service CIDR and add it to `upstream.allowed_ips` in the proxy config. Because that list replaces the RFC1918 default, keep in it the private ranges your other upstream MCP servers use.